# Worked Example: A Pre-Activated Zoom User Ready for a Meeting

Suppose an automated system must create a Zoom account and schedule a meeting for it straight away. The "User and Meeting Creation Chain" guide in the Zoom plugin (anthropics/knowledge-work-plugins repository) recommends the `autoCreate` action for automated provisioning, since it produces a pre-activated user who is active at once, with no activation email. The guide adds that `autoCreate` requires user type 2, which is Licensed (type 1 is Basic).

The guide's `createUserAutoActivate` function posts to `https://api.zoom.us/v2/users` with the headers `Authorization: Bearer <access token>` and `Content-Type: application/json`. The JSON body pairs an `action` with a `user_info` object holding the email, type, first name, last name and password:

```javascript
{
  action: 'autoCreate',  // User is immediately active
  user_info: {
    email: userInfo.email,
    type: userInfo.type || 2,  // 2=Licensed (required for autoCreate)
    first_name: userInfo.firstName,
    last_name: userInfo.lastName,
    password: userInfo.password || generateSecurePassword()
  }
}
```

If the caller passes only an email, a first name and a last name, two defaults apply. The type becomes 2, and a password is generated from 16 random bytes from Node's crypto module, encoded as base64 and followed by the suffix `!Aa1`:

```javascript
function generateSecurePassword() {
  const crypto = require('crypto');
  return crypto.randomBytes(16).toString('base64') + '!Aa1';
}
```

The function returns the new user with `status: 'active'`. The system can then take the chain's final step and call `POST /users/{userId}/meetings` for that user, which returns `meeting_id`, `join_url` and `start_url`.